**Reply stopped halfway with no error. What do I compare against?**

*Total beginner. A streamed answer from `claude-opus-5-6` through the Messages API just ended early. How can I tell if a safety filter did it?*

Look at `stop_reason` once the stream is over. If a safety classifier stopped the response, the value is `"refusal"`. The stream closes normally, without an error event, and the stop reason comes only at the end. With the Python SDK:

```python
with client.messages.stream(
    model="claude-opus-5-6",
    max_tokens=1024,
    messages=messages,
) as stream:
    response = stream.get_final_message()

if response.stop_reason == "refusal":
    messages.pop()
```

The `messages.pop()` call drops the declined turn from your history list; while it stays, later requests to the same model keep getting refusals. Replace any partial text that you displayed.